A materials planner working out how quickly a component gets consumed has two questions about the plant's assistant: where it sees consumption and upcoming need, and where it learns what time the business system thinks it is. The Claude for Manufacturing plugin answers both with specific Infor M3 calls. Usage and open demand come from `MMS080MI_LstMtPlByItmWhs`, using `PlanningDate`, `TransactionQuantity`, `OrderCategory` and `OrderNumber`; the Oracle NetSuite counterpart is usage history. The server clock comes from `ARS200MI_ServerTimeZone`, whose field is `UTCTime`, and the NetSuite counterpart is the account time zone. Both calls are in the table in `shared/erp-connectors.md` that lists the only M3 calls a skill may make.